**Reference card: variations on a `tags.claude_apps` report**

*Scope:* Usage and Cost Analytics API reports that include chat and session tags, in beta for eligible Claude Enterprise organizations. These tags label chats and Claude Code and Cowork sessions outside claude.ai projects. `cost_code` stands in for your own tag key.

**Base request.** Group by `tags.claude_apps[cost_code]`. Expect a row per tag value that has usage or cost, and a single additional row for usage with no value. Amounts are expressed in cents. The value sits in the row's `group`:

```json
{ "tags": { "claude_apps": { "cost_code": "CC-4410" } } }
```

**Variations.**

| Question | Grouping | Further step |
| --- | --- | --- |
| How much of each value's cost comes from projects? | The tag plus `claude_project_id` | Per value, total the rows that have a project ID. |
| Who has usage with no tag value? | `actor`, replacing the tag | Add a `claude_apps` filter with an empty value. |

In URL form, the empty-value filter reads:

```
tags[claude_apps][cost_code][]=
```

The two variations treat the tag dimension differently. The first keeps it and adds a second dimension, while the second drops it from the grouping and filters on the tag instead.

**Cautions.** Grouping by `tags.claude_apps` has limits, which should be checked before you change the date range or add another dimension. The considerations that govern a report by project tag carry over to reports with chat and session tags.